Three developers on a parking-payments backend all run Claude's coding tool in the terminal. One uses the company's API key, one signs in with a personal Max plan, and one comes through a parent company's Claude Enterprise account. They assume the company's no-storage agreement treats them alike.

It covers only the first. Legacy zero data retention (Legacy ZDR) applies to Claude Code when it is used with API keys from a Commercial organization, meaning one under Anthropic's Commercial Terms of Service. Even then, if metrics logging is enabled in Claude Code, productivity data such as usage statistics is exempted and may be retained. Claude Code on a consumer plan such as Max is excluded. Claude Code on Claude Enterprise is also outside Legacy ZDR and has a separate ZDR offering. Using the Commercial organization's API keys brings a developer under Legacy ZDR.